A win-rate improvement of up to 40% depends, in Anthropic's account, on whether sales teams trust AI output enough to use it during live deals. Reliable coaching scores get used by managers, and well-calibrated follow-up emails get sent by reps. The outputs in question were Claude-generated coaching scores, CRM data and emails. The 40% figure is an upper bound reported by customers of Attention, the AI sales platform profiled in Anthropic's case study.